`to_relative_coordinates` is a Python helper that turns a pixel coordinate returned by Claude into relative coordinates in [0, 1]. It takes the dimensions of the image uploaded to the Claude API and calls `resized_size`, a companion helper in your code that returns the width and height Claude resized the image to before padding. It then divides by those resized dimensions. The defaults suit standard-tier models; high-resolution-tier models need `max_edge=2576` and `max_tokens=4784`.

```python
def to_relative_coordinates(x, y, original_width, original_height,
                            max_edge=1568, max_tokens=1568):
    resized_w, resized_h = resized_size(
        original_width, original_height, max_edge, max_tokens
    )
    return (x / resized_w, y / resized_h)
```